**The ceiling on a fix: arithmetic before editing**

Eval hill-climbing improves a Claude-powered app in rounds: change something, rerun a fixed eval, then keep or revert. Two quantities bound what a round can teach. The first is the *noise floor*, the score movement the eval shows without any real change. The second is the *ceiling* on a proposed fix.

The ceiling comes from counting. The analyzer, a fresh subagent that reads only train-split transcripts, states how many train cases show a failure behavior and how much of the target metric those cases lose. A fix returns at most that loss, even if it works perfectly.

When the effect of a change is smaller than the floor, the decision to keep it or revert it is mostly luck. The floor drops when the eval runs more reps per case or contains more cases.

This arithmetic explains the preferred style of edit. A reworded line seldom moves the score far enough to register. A fix has to capture most of its ceiling to be visible, so it goes to the cause: the prompt section that produces the behavior is rewritten, or the absent rule or capability is added.

Going to the cause does not imply a long patch. Suppose a travel assistant quotes the wrong baggage allowance in many cases because its prompt never states the allowance. One added fact removes the behavior. A new tool or a different `effort` setting can likewise be the entire fix, because a change is judged by its effect on the metric and not by its line count.